**Q: Our team keeps its infrastructure in version-controlled config. Can we define our Claude workspaces and agents that way too, or do we have to script every change?**

You can define them as code with Anthropic's official Terraform provider, `anthropics/anthropic`. It gives you declarative management of Claude Platform resources, and workspaces and agents are both examples of what it manages. Declarative means that your configuration describes the resources you want to exist, instead of listing the calls that create or change them. The provider has a different job from Anthropic's client SDKs. The SDKs are general-purpose Messages API clients, while the Terraform provider is the tool for managing platform resources as code.